A gap in pace between design and engineering set off the work that led to Claude Design. After Opus 4.5 arrived in November 2025, Anthropic's Claude Code team began shipping fast and aggressively, and the engineers' output rose well beyond its earlier level. The lone product designer on Claude Code for VS Code, whose beta had come out at the end of September, was still working at his old speed alongside two engineers. That designer, Nate Parrott, went looking for a means of catching up.